**Troubleshooting: Claude Code loses track of your work after compaction**

**Symptom.** Partway through a long Claude Code session, the conversation is compacted. Afterwards Claude seems to start cold and no longer knows which files the work involved.

**Cause.** Compacting a long conversation drops a lot of detail, and that can include the current state of the task.

**Fix.** Add a hook, which is code that Claude Code runs at a fixed event in its loop. Use the SessionStart event with the `compact` matcher. That combination runs right after compaction, and whatever the hook prints is put back into context. Have it print a short summary of the files in progress so that Claude resumes where it stopped. A simple version lists uncommitted changes:

```json
{
  "hooks": {
    "SessionStart": [
      {
        "matcher": "compact",
        "hooks": [{ "type": "command", "command": "git status --short" }]
      }
    ]
  }
}
```

With this block in a settings file such as `.claude/settings.json`, the output of `git status --short` returns to the conversation after each compaction.

**If the summary still does not appear:**

- Check the event name. PostCompact also fires after compaction, but it is the wrong choice for re-injecting context. SessionStart with `compact` is the one whose output gets back into the conversation.
- Check the matcher. The `startup` source limits a SessionStart hook to fresh starts.
- Check the output stream. On SessionStart, plain text on standard out with exit code 0 is added to context, while standard error is shown only to you.
- Run `/hooks` to confirm that the hook is registered.